Looking at a long list of Zoom SDK releases between production and the newest version, a staff engineer at a webinar startup sees two extremes: one giant jump, or a separate upgrade for every small release. Neither appeals to her.

The SDK Upgrade Workflow in the partner-built Zoom plugin (anthropics/knowledge-work-plugins repository) splits the upgrade into hops, meaning jumps from one version to a later one. Its default strategy is that patch and minor jumps can often be grouped, while major changes should be isolated into dedicated hops. The recommended hop pattern is:

1. `current -> next safe checkpoint`
2. `checkpoint -> next major boundary`
3. Repeat until latest

She can often fold several small releases into a single hop, then give each major change a hop of its own. Every hop is validated before the next begins.